**Timeline: what enters context during a Claude Code session**

**Session start.** Any output style, a file in `.claude/output-styles/`, injects its instructions into the system prompt. Anthropic says this position gives output styles higher instruction-following weight than CLAUDE.md, rules, skills, subagents or hooks, and it advises using them judiciously. For each subagent (an isolated assistant for a side task), the name, description and tool list load now.

**After the first request.** The output style is cached for the session.

**Claude delegates a task.** It calls a subagent via the Agent tool and passes a prompt string. The subagent starts in a fresh context window of its own, and the body of its definition never enters the parent conversation.

**The subagent finishes.** Its final message, often an aggregate of many subtask results, comes back to the main session along with metadata. Nothing else returns.

**A hook blocks a tool call.** Hooks are handlers that fire on lifecycle events. The blocking hook's standard error is saved in context, which tells Claude why the call was denied.

**Just before compaction.** A hook on the `PreCompact` event copies the chat history to a file. Claude does not learn which file, because most hook output stays out of the main window unless the configuration explicitly returns it.

**Compaction.** The output style is unaffected, since output styles are never compacted. Skills, which are folders of instructions whose bodies load when invoked, are re-injected up to one total budget shared by all the invoked skills. In a session that invoked many of them, the oldest drop first.